While debugging last month, a backend developer named Arjun pasted an API key into a chat. Now he has exported his Claude Desktop on third-party (3P) data for a new laptop and plans to drop the zip file into a team folder that everyone can browse, since that is the quickest route.

The export zip file isn't encrypted. Anyone who opens it can read the data inside, including any passwords or API keys written in it, so a colleague browsing that folder could read Arjun's key.

He should keep the file private and copy it to the new device only in a way that his organization allows. Once he has imported it through **Settings > Import & export** and no longer needs it, he deletes every copy, including the one on the old laptop and any left along the transfer route.